In the Claude API, `web_fetch_tool_result` is the block that carries the outcome of the `web_fetch` server tool, a tool that Anthropic runs. When Claude calls `web_fetch` directly in parallel with a client tool (one your code runs), the fetch is deferred until you send your `tool_result` blocks. The response to that follow-up request opens with the `web_fetch_tool_result` block, whose `tool_use_id` is the `srvtoolu_` id from the previous response. Claude's newly generated content comes after it, along with a fresh `stop_reason` such as `end_turn`.